**Department got renamed. Can one script rename all its Claude Enterprise groups?**

*About a dozen groups carry the old name. Some we made ourselves, and some arrived from our identity provider sync.*

The script can handle the ones you made. An Enterprise Admin API key with the `write:rbac_groups` scope can create, rename and delete groups, and add or remove their members.

The synced groups are the exception. A group provisioned by your identity provider has `source_type: "scim"`, and the provider owns both its name and its membership, so the Admin API cannot change either. Have the script list the groups first (group reads need `read:rbac_groups`), skip every `scim` group, and print those for someone to rename in the identity provider.